**Hi! Going role by role through our EFS stack, and "maintenance" sounds vague. What's it really allowed to do?**

In an Enterprise Frontier Safeguards (EFS) customer-held S3 bucket, `anthropic-efs-${RoleDigest}-maintenance` gives Anthropic three kinds of access (RoleDigest is the value that makes the stack's role names its own):

1. It reads, writes and soft-deletes objects under `slab/`, `media/` and `slab-manifest/`, and under the same folders inside `safeguards-data/`.
2. It reads the inventory reports under `inventory/` and `safeguards-data/inventory/`.
3. It reads the bucket's configuration, such as versioning, lifecycle and encryption settings, and the bucket policy (`s3:GetBucketPolicy`).

Its deletes use `s3:DeleteObject`, which is a soft delete on this versioned bucket. The policy has no `s3:DeleteObjectVersion`, so the maintenance role never removes an object version.